**Does saying no end the desktop agent's run?**

Declining an action doesn't stop the run in the Claude SDK computer toolset (beta, Python and TypeScript). The declined call comes back to Claude as an error result while the loop continues. Say a reviewer rejects some text entry: Claude then reads `The user did not grant permission to run 'type'. Do not retry it unless the user asks you to.` The decision behind that message comes from the `confirm` callable, the approval function given to the driver's constructor.